**`anthropic-user-profile-id` has no effect on Claude Managed Agents**

`anthropic-user-profile-id` is the header that ties a Claude API request to a user profile, the record for one end customer. Sessions in Claude Managed Agents are an exception: they disregard the header, and the usage they generate isn't attributed to an end customer. If Managed Agents is how you serve end customers, get in touch with your Anthropic account team.